# Worked example: four symlinks in one Claude Code session

A developer's project contains several symlinks (symbolic links, paths that point to other files). She refers to them with `@` mentions, which name a file in the prompt for Claude Code to read, and she asks for edits.

**First link.** She mentions `config/shared.yaml` and gets `not read: symlink is broken or leaves the project`. The link isn't broken, and its target sits outside the project, so she asks Claude to read the target file. Had the link been broken, the fix would have been to repair it.

**Second link.** Mentioning `config/credentials` returns `not read: symlink to a likely secret`. The file behind the link was not read. She wants Claude to see it, so she adds a `Read` allow rule, a permission rule that allows reading, for the file that the link points to. She then mentions the symlink a second time.

**Third link.** She asks Claude to change `settings/current.json`, and the write stops with `Refusing to write <path>: it is a symbolic link. Write to the link's target path instead`. The link points to `settings/v2.json`, so the edit goes to that path.

**Fourth link.** A path named `tmp/console` turns out to lead into `/dev`. Claude Code answers `Cannot use '<path>': it is or leads to a device or process file`. She supplies a different path, one that leads into neither `/dev` nor `/proc`.